**Troubleshooting: older Linked billing apps with `org:billing_attribution`**

These entries cover Linked billing (beta, Claude Platform OAuth on the Claude API), where a customer's own Claude organization pays for Claude usage in your product. They concern OAuth apps that predate the `billing:attribution` scope and still have its deprecated counterpart, `org:billing_attribution`.

**A pushed authorization request gets `invalid_scope`.**
Look at the scope list that you sent. Either of these combinations is refused:

```text
org:billing_attribution billing:attribution
org:billing_attribution offline_access
```

The deprecated scope can't share a request with those scopes. Send `org:billing_attribution` by itself, or drop it and ask for `billing:attribution offline_access` once the app has both turned on.

**The back end treats the `access_token` from the code exchange as the customer's token.**
Check what the customer approved. If it was only `org:billing_attribution`, the exchange still returns an `access_token` field, but the value isn't a customer's own access token. Stop using it that way. Bill this customer by authenticating as the app's operator service account, the identity that your back end uses for the app.

**Billing stopped for a customer who approved only the deprecated scope.**
There are two documented causes to check. The customer's connection may have ended, or someone may have turned off operator-only authentication for the app. When that setting is off, only customers' own access tokens can bill.

**`org:billing_attribution` was removed on the Permissions tab and you want it back.**
The Claude Console offers no way to restore it. Removing the deprecated scope from an app is final.